**What each capability of Code Modernization depends on**

Running old and new code side by side is the strongest proof the Code Modernization plugin offers, and it requires a build toolchain for the stack; lacking one, the plugin announces that it is using recorded-output tests instead. Entry points and data lineage need the full system in the tree (DDL, copybooks, deployment descriptors). The report, proof, shard builder and map use Python 3.8 or newer as `python3`, with `python` or `py -3` working on Windows. Size metrics come from `scc` or `cloc`. All of these are optional, and `preflight` checks every one.